The viewer role, `roles/claude.viewer`, gives its holder access to data as well as metadata on Claude Models on Google Cloud (Anthropic managed). Three of the Google Cloud IAM permissions in this predefined role reach content:

- `files.get` authorizes downloading a file through `GET /v1/files/{file_id}/content`.
- `messageBatches.get` authorizes downloading results through `GET /v1/messages/batches/{message_batch_id}/results`.
- `skills.get` authorizes `GET /v1/skills/{skill_id}/versions/{version}/content`.